**Writing multi-line prompts in an editor's terminal**

Jonas runs Claude Code inside the VS Code terminal and drafts his longer prompts in a scratch file, because he has no convenient key for starting a new line. Running `/terminal-setup` fixes that: it installs a Shift+Enter keybinding for newlines. The same keybinding is installed in Cursor, Devin Desktop, Alacritty and Zed.

What the command does depends on the terminal, as two of his teammates found. Sofia works in Apple Terminal, where `/terminal-setup` turns off the audible bell instead. Ken uses iTerm2, where it turns on clipboard access so that Claude Code's `/copy` command works. Each of them types the same thing:

```
/terminal-setup
```